**Q: I just finished the first-time agent identity setup on my Docker Compose stack for self-hosted Claude Managed Agents, including the `docker-compose.yml` edit. A plain restart picks it up, doesn't it?**

A restart isn't the step to use here. After the initial setup of agent identity, the feature that signs a token naming each agent, go to the directory containing the Compose file and run:

```bash
docker compose up -d
```

This applies to the Compose stack after a setup that included editing the `cma-server` service's volumes to give it the signing key. Two situations call for something else. On Kubernetes, follow the regular procedure for applying a change to the settings file. Use that same procedure when you have changed only the settings or the key files.